A mobile app has shipped, and its maintainer, Owen, wants Claude to keep reading one codebase but stop changing it when working through his team's Claude Tag setup.

That setup is a Bundle, which has one list of GitHub repositories with write access and another with read-only access. Update Bundle Repositories in Anthropic's beta organization API replaces them:

```
POST /v1/organizations/claude_tag/bundles/{bundle_id}/repositories
```

A list left out of the request is unchanged, and null or an empty list clears it. To move a repository from one list to the other, Owen must send both lists: the write-access list without the repository and the read-only list with it. An entry that the list does not already hold must be available to the organization.